Before drafting a new course on handling refund calls, a customer support team lead wants to check whether someone already built one last year. She would rather look it up from her Claude conversation than start from zero and duplicate work.

The Articulate plugin for Claude covers this. Besides helping build interactive training, it lets users search and browse their existing courses in Articulate. Its marketplace listing names two key use cases: "Create a training outline" and "List trainings." For her question, she uses the second one and looks through the courses that already exist. If nothing on refund calls turns up, she moves to the first use case and describes the topic, goals, audience and depth so that an outline is created for her in Articulate.